The BoldTrail BackOffice plugin, a real estate listing in the Claude marketplace on claude.com, shows two commission tools and two comment tools. Its commission tools are `apply_commission_plan` and `assign_commission_plan_to_user`. Its comment tools are `add_transaction_comment` and `add_transaction_task_comment`, whose names distinguish a comment on a transaction from a comment on a transaction task.